**Why the date of a stock count matters**

If stock was counted on the 1st and today is the 15th, projecting from today at face value can give a fast mover a stockout date already in the past, since every later figure depends on dividing stock by the daily sales rate. The remedy starts with asking when the count happened. Claude should then net out the two weeks of sales or ask for the fast movers to be recounted, and state which approach it took. This instruction is one of the gotchas in the inventory-planner skill of Anthropic's small-business plugin.